**AWS prerequisites for the Claude apps gateway Terraform module**

The Claude apps gateway AWS Terraform module (anthropics/claude-code) expects several things to exist beforehand:

- A VPC with two or more private subnets in different availability zones, plus NAT egress.
- An ACM certificate for the internal gateway hostname.
- Amazon Bedrock model access enabled in the console, with the one-time use case form submitted. Cross-region `us.anthropic.*` profiles need model access in each region that the profile spans.
- A remote backend, when the deployment is for shared use.

Terraform state for this module holds secrets and must never be committed.